**Results that go stale during a cost-reduction search**

An eval-driven search for a cheaper Claude configuration chooses a model, a prompt and an effort level at different moments. Each choice is made with the others held at whatever values they had then, so a later change can undercut an earlier result. The steps after the model × effort walk are ordered around this: a prompt hillclimb on the frozen model (Step 3), a re-probe of one cheaper cell (Step 4) and a registered joint confirm (Step 5). A cell here means one model at one effort level.

The walk's verdicts are the first results to expire. A cheaper cell that failed did so under the old prompt, and cleanup can make it viable. In one measured migration, the mid tier at low effort scored 0.64 with the dated prompt and 0.98 after transcript-driven cleanup on the frozen model. Step 4 gives one such cell a fresh test.

The winning prompt is the second result at risk. It was selected at the earlier effort point, and the direct interaction between prompt and effort is unmeasured. A prompt tuned while the model was thinking richly may not hold up once effort drops.

Step 5 insures against that. Effort is re-sampled around the chosen point at n>=3, and the run tests the whole (model, prompt, effort) configuration, on held-out cases if there are any. Three adoption gates, namely quality band, cost margin and mechanism, are registered before it fires. The number from this run is the one to report.